**My Claude Managed Agents session is created but just has an ID so far. How do I actually tell it what to do from Ruby?**

Send it an event of type `user.message`. The Ruby SDK method is `client.beta.sessions.events.send_`, which takes the session ID and an `events` array. The message text goes in a `content` array of blocks:

```ruby
client.beta.sessions.events.send_(
  session.id,
  events: [{
    type: "user.message",
    content: [{type: "text", text: "Review the auth module"}]
  }]
)
```

The underscore at the end of `send_` is not a typo: the SDK adds it to avoid shadowing Ruby's `Kernel#send`. If you want to read the agent's response as it happens, open the session's event stream before making this call, because the stream delivers only events that occur after it opens.